# How to Start, Finish and Cancel a Loop with the Ralph Loop Plugin

Ralph Loop is a Claude Code plugin that repeats one prompt so that Claude can improve its work over several iterations. These steps follow the plugin's help command.

**1. Start the loop.** Run `/ralph-loop <PROMPT> [OPTIONS]`. The loop begins in the current Claude Code session.

```
/ralph-loop "Refactor the cache layer" --max-iterations 20
/ralph-loop "Add tests" --completion-promise "TESTS COMPLETE"
```

**2. Choose the options.** `--max-iterations <n>` sets how many iterations may run before the loop stops automatically. `--completion-promise <text>` sets the promise phrase, the text that signals the task is complete.

**3. Let it run.** The help command says that `/ralph-loop` creates a state file at `.claude/.ralph-loop.local.md`. From then on, the plugin's stop hook intercepts each attempt to exit and supplies the same prompt again. This goes on until the promise is detected or the iteration maximum is reached.

**4. Know the completion signal.** To signal completion, Claude must output a `<promise>` tag, and the stop hook watches for that specific tag:

```
<promise>TASK COMPLETE</promise>
```

*Warning:* if that tag never appears and no `--max-iterations` limit was given, the loop runs infinitely.

**5. Cancel by hand when needed.** To end an active loop, run:

```
/cancel-ralph
```

The command first checks for the active loop's state file, then removes `.claude/.ralph-loop.local.md`, and finally reports the cancellation together with the iteration count.